**Q: Ad frequency: what is it, and how high is too high?**

A: Frequency is the number of times the average person saw an ad. According to the diagnostics reference of the ad-manager skill in Anthropic's Small Business plugin, frequency above 3-4 in a month means the audience is exhausted. The reference's worked example, a 30-day paid social read for Okonkwo Mechanical, shows both sides. The Spring Tune-Up campaign has a frequency of 2.1 and is rated Working. The Emergency Repair campaign has a frequency of 4.6, costs USD 123 per lead and is rated Problem, with the note that the frequency says the audience is used up, not that the offer is wrong.